**153.61.216.0/21 versus 153.61.208.0/21 by traffic type**

Among the outbound ranges Anthropic connects to customer systems from, `153.61.216.0/21` is listed for Git hosts, connectors, webhooks, inference hooks, encryption key services, identity federation, OpenTelemetry trace deliveries and Claude Tag's connected services. `153.61.208.0/21` is listed for file downloads. Every one of these traffic types can also originate from `160.79.104.0/21`. The mapping is partial and leaves out some kinds of traffic, and on Claude Platform on AWS the trace deliveries come from other addresses that can change.